**Just checking: I need my own Perspective AI account before the Claude connector works, and Claude operates in the workspaces I can already open?**

Correct on both counts. The Perspective AI connector requires a Perspective AI account, and you sign in with OAuth to link it. Once you have signed in, Claude works inside the workspaces that you already have access to. Those workspaces are where Claude carries out the connector's tasks, such as designing and launching AI-moderated interview studies, reading transcripts and running analysis on the conversations.